**The size of a Block migration, and when AI began to handle it**

Hundreds or thousands of separate pull requests, spread over multiple repositories and millions of lines of code, can make up a single migration at Block. Carrying out company-wide changes of this kind with AI was a long-held dream that seldom worked in 2025, Block's Bradley Axen recalled in October 2026. By 2026, he said, AI played a major part in every large-scale migration the company ran. He noted that frontier models had needed an especially well-shaped problem to excel until the arrival of Claude Fable 5.